The Lusha plugin for Claude, a tool for finding and enriching B2B contacts and companies, includes a capability called workspace tables. With it, a user can save results to a Lusha table, and the user's team can reopen that table afterward. Lusha lists the feature among the plugin's uses in the Claude marketplace.